**Q: As an MCP SDK maintainer, do the new beta and stable deadlines mean Tier 1 has to ship extensions and experimental features too?**

They don't. SEP-3398, the Model Context Protocol release-cycle proposal accepted 2026-10-14, uses those milestones to make release expectations explicit: Tier 1 SDKs publish betas 1.5 months before release and stable support before the specification is published. Experimental features and extensions stay excluded from mandatory tier coverage, and tier assignment procedures are unchanged. A missed milestone is escalated to Core Maintainers and the SDK Working Group and disclosed in release guidance, but it doesn't postpone publication or automatically change an SDK's tier.